**A team member is missing from Claude Code usage reports**

An Owner, Admin or other eligible viewer on a Team plan, Enterprise plan or the Claude Console may look for a particular person in Claude Code usage analytics and not find them. The step to take is to have that person update Claude Code to its most recent version, since no version before 2.0.28 supports the analytics feature. If the update has to be done by hand, the user runs this command:

```
claude update
```